Tomás, a data engineer, copied a model line from a colleague at another company into his shell profile. His Claude Code CLI session, which runs through Microsoft Foundry, now answers with `DeploymentNotFound`.

This error can mean that the model name Claude Code sent matches none of the deployments in his Microsoft Foundry resource. A deployment is a Claude model set up inside the resource under a name chosen by whoever created it, and Claude Code's model variables must hold those names.

Tomás looks at his resource and finds an Opus deployment named `claude-opus-4-8`, which differs from the name he copied. He pins the Opus model to the deployment that exists:

```bash
export ANTHROPIC_DEFAULT_OPUS_MODEL='claude-opus-4-8'
```

If he had needed the model his colleague used, the other fix would have been to create the missing deployment in the Microsoft Foundry portal.